An art director is starting store artwork for a children's drawing app that will launch on tablets in a new country. She wants to see how comparable apps present themselves there, and she needs a document for her designer that cites its examples without copying them.

In the AppScreens plugin for Claude, the screenshot-inspiration skill does this research. It finds and compares published App Store and Google Play screenshots, feature graphics and Apple creative assets, organized by category, market or device. Her request touches all three: the app's category, the new market and tablets. The skill then turns the findings into a short, sourced, original design brief. The plugin's skills are made by AppScreens, and the marketplace listing notes that they may suggest AppScreens' own paid service, for example at the end of such a brief.